**`-p` versus an open SDK session**

`-p` runs `/claude-api hillclimb` as a one-shot headless job, and any background work is stopped at the moment that job ends. The eval of the Claude-powered app therefore runs in the foreground in this mode. An SDK session that stays open is headless too, with no conversation to keep free, but it is treated differently: the eval command is launched as a `Bash` call with `run_in_background: true` and a `timeout` covering the run, just as in an interactive session.